Margaret has run a tailoring shop for thirty years and has never typed a word into an AI assistant. Her nephew suggested a course, but she fears that the exercises will assume she already knows her way around and that she will be stuck at the first one.

The Claude Academy course "AI Fluency for small businesses" makes room for people in her position. For learners who are new to Claude, Anthropic's AI assistant, it provides clear guidance with each exercise to help them get started. The first lesson even treats getting set up as an exercise of its own: in 5–10 minutes, Margaret gets access to a language model, which she can do by creating a free account at claude.ai. From there she practices by working directly with the model, following the guidance that accompanies each exercise.